An operations manager planning next year's hiring asks how the work of handling outages might be divided between people and software. Maurice Rochau, Senior Product Manager at Grafana Labs, offered a prediction in Anthropic's case study on the Claude-powered Grafana Assistant. "AI will greatly shape the observability space," he said. He called the combination of humans and agents powerful: agents help sift through relevant incidents and data to give a cohesive map of the situation, while people focus on delivering fixes. The case study also reported Grafana's next step. The company planned to explore Model Context Protocol integrations further, seeking deeper capabilities that would give customers more tools for solving observability challenges. The manager treats these as Rochau's forecast and Grafana's stated plan.